**New to this. When someone at my company sends Claude a prompt, what does Inference hooks actually do with it?**

It makes a round trip for a verdict. Whatever your organization chose to check, by default prompts and tool calls, goes to your organization's AI security server and is held until that server answers allow or deny, before Claude processes it. The feature exists only for Claude Enterprise organizations.

The effect depends on your settings. With **Enforce verdicts** off, the server is never contacted. With it on and **Mode** set to **Shadow mode**, verdicts come back but a deny blocks nothing. With it on and **Mode** set to **Allow the request** or **Block the request**, a deny blocks the request.